Late on a Friday, an editor asks Kofi to add a count of subjects to the article summaries that his script extracts with Claude on Amazon Bedrock. He expects to reopen a schema definition and rework it.

His script uses the flexible `to_json` approach, in which one generic tool accepts any object and the prompt describes the fields, so only the prompt has to change. Kofi finds the structure listed in his prompt, which already has `"title"`, `"author"` and `"topics"`, and adds one line:

```python
"num_topics": int # Number of topics mentioned
```

That line asks for an integer field holding the number of topics. The schema of the `to_json` tool needs no modification, because it already allows additional properties.